Claude Opus 5 and Claude Opus 4.8 match line for line in Anthropic's cost estimate for content moderation. Each is listed at $5.00/MTok for input and $25.00/MTok for output, with MTok meaning a million tokens. On a monthly load of 1 billion posts at 100 characters each, input comes to $143,000, output comes to $37,500, and the sum is $180,500 USD. Actual costs might differ from this estimate.